A promotional note for Automations.app services can appear at the close of results from one BigQuery plugin in the Claude marketplace. The listing discloses this itself and describes the vendor promotion as optional. A person who uses the plugin to build a GA4 export, Search Console or ecommerce report might therefore see such promotion after the main output. The plugin in question is Google BigQuery - Automations.app.